**`--mcp-config`, @-mentions and images in Claude Code 0.2.75**

The `--mcp-config` flag was added in Claude Code 0.2.75 on April 21, 2025, to run one-off MCP (Model Context Protocol) servers:

```bash
claude --mcp-config <path-to-file>
```

That version also let users @-mention files to add them directly to context, and drag in or copy and paste image files directly into the prompt.